One reply in a tailoring shop's fabric estimator held two JSON objects: a first attempt and a corrected one. The developer asks Claude Sonnet 5.5 for JSON in the prompt and grabs everything from the first `{` to the last `}`. The model occasionally writes a draft before its final JSON, and that range includes both.

Parse the last JSON value instead. Read only the `text` blocks of the Claude API response, and treat `stop_reason` `"max_tokens"` as a failure. Try a parse at each `{` or `[`. After a success, continue from that value's end so nested values aren't counted on their own, and keep the last value found. In Python:

```python
import json

def last_json(text):
    decoder, last, i = json.JSONDecoder(), None, 0
    while i < len(text):
        if text[i] in "{[":
            try:
                last, i = decoder.raw_decode(text, i)
                continue
            except json.JSONDecodeError:
                pass
        i += 1
    return last
```